# Questions and Answers: Why Spotify Chose Claude Code for Background Coding

These answers draw on Anthropic's customer case study of Spotify.

**What did Spotify build on?**
It used the Claude Agent SDK, a set of tools that helps developers build agents on top of Claude Code, to create a background coding agent for code migrations.

**What were the stated selection reasons?**
The team picked Claude Code for three qualities: it proved easy to prompt, effective at navigating codebases, and straightforward to integrate with existing infrastructure.

**Did Spotify have to build a custom interface?**
No. Spotify's focus was automated background coding over interactive development, and this eliminated the need for custom user interfaces.

**How was the agent fitted to existing workflows?**
Claude Code's hooks system enabled deterministic actions before and after the agent ran, and these integrated with the workflows Spotify already had. Spotify's engineering team also collaborated with Anthropic's Applied AI team on best practices throughout the process.

**What checks happen before a pull request is sent?**
The agent runs formatting, linting, builds and tests. This verification process is meant to ensure that its changes are valid, shippable code, reducing both manual review and repetitive engineering work.

**Which model did Spotify use as its default?**
Sonnet 4.5, at the time of the case study. Niklas Gustavsson, Chief Architect and VP of Engineering, said Spotify adopted it as the new default because it then led on the metrics that matter for fleet-wide engineering at scale. Of Claude more broadly, he said: "Claude has consistently delivered the strongest performance for large-scale code transformation work, which is why it has become our model of choice over the past six months."